**Q: Where do I send users so they can approve my Zoom app?**

Redirect them to Zoom's OAuth 2.0 authorization URL. The Zoom plugin in Anthropic's knowledge-work-plugins repository gives it this way in its authentication reference:

```
https://zoom.us/oauth/authorize?response_type=code&client_id={clientId}&redirect_uri={redirectUri}
```

Three query parameters appear in it. `response_type` is set to `code`, `client_id` takes your client ID in place of `{clientId}`, and `redirect_uri` takes your redirect URI in place of `{redirectUri}`. In the flow that the reference describes, this redirect happens after the user clicks "Connect with Zoom". Once the user grants permission, Zoom redirects back with an auth code, which the app then exchanges for an access token.